Protocol subsection 7.2, as guided by the clinical-trial-protocol skill in Anthropic's anthropics/healthcare repository, gives five criteria for a participant's complete withdrawal from a study. The participant withdraws consent for all study procedures; the participant is lost to follow-up, meaning they cannot be contacted despite documented attempts; the investigator identifies a safety concern requiring immediate study discontinuation; the sponsor terminates the entire study; or the participant dies.